**Builds and submissions in the Expo connector**

The Expo connector on the Claude marketplace includes a feature called Builds and submissions. With it, the agent can start cloud builds, cancel them, inspect them and read their build logs. It can also submit apps to the App Store and Google Play. Submission has a prerequisite: an Apple or Google developer account must be connected on expo.dev.